Employees beyond the engineering ranks were the focus of a Claude expansion that Anthropic announced on November 9, 2026. The company putting Claude, including Claude Code, in the hands of more of its staff was JPMorganChase, which was carrying out the rollout across the whole firm. Anthropic filed the announcement under its Enterprise category, with Claude Code as the featured product.